**Q: Our NCR shows `no_searchable_history` for recurrence. How should that be written up, and does the root-cause-capa skill in Claude for Manufacturing redo the history search?**

A recurrence value of `no_searchable_history` is not a first occurrence, and the skill says it must never be written as one. On the second point, the skill does not re-derive recurrence. The NCR (nonconformance report) already carries a recurrence finding from the history search made when it was created. The skill tells Claude to read that finding forward into the root-cause investigation and to weight it heavily. Recurrence is one of the skill's four pattern checks, alongside SPC drift, clustering and correlation with a maintenance event.